**`client.beta.models` across the Claude SDKs**

`client.beta.models` holds the same Models methods as the non-beta namespace and is where beta headers are sent from in SDK versions for API version `2026-10-21`. The non-beta methods lost `betas` (`Betas` in C# and Go, `.addBeta()` in Java).

| Language | Beta entry point |
|---|---|
| Python, TypeScript, Ruby | `client.beta.models` |
| C#, Go | `client.Beta.Models` |
| Java | `client.beta().models()` |
| PHP | `$client->beta->models` |

These methods return `BetaModelInfo` where the non-beta ones return `ModelInfo`. Ruby's names are `Anthropic::Beta::BetaModelInfo` and `Anthropic::ModelInfo`.